Sofia recruits nurses and needs an hour when three interviewers are all available. Her colleague building the booking page also wants its shading to use the same palette that Zoom defines for calendars.

Two single-operation groups in the Zoom Calendar API answer these needs, according to the Calendar reference in the Zoom plugin for Claude (repository anthropics/knowledge-work-plugins):

```
POST /calendars/freeBusy    Queryfreebusy
GET  /calendars/colors      Getcolor
```

`Queryfreebusy`, under the freebusy tag, queries free/busy information for a set of calendars, so the booking page can ask about the three interviewers' calendars together. Although it is a query, its method is POST, and the path is spelled `freeBusy` with a capital B. `Getcolor`, under the colors tag, is a GET request that retrieves the color definitions for both calendars and events. Neither path contains a calendar identifier.